From a throwaway debug container, the developer of a comic-script brainstorming app asked for the app's identity token and got nothing. The app uses a Python token provider for Workload Identity Federation, so no file exists to inspect.

Idira Secure Workload Access (SWA) doesn't issue a JWT-SVID, its short-lived identity token, to a debug container or host shell that the node group's policy doesn't match. The check belongs where the workload runs, here through `kubectl exec` in the application container. With `SPIFFE_ENDPOINT_SOCKET` set to the SWA Agent socket, py-spiffe fetches a token to decode:

```python
import base64, json
from spiffe import JwtSource

with JwtSource() as source:
    svid = source.fetch_svid(audience={"https://api.anthropic.com"})
payload = svid.token.split(".")[1]
claims = json.loads(base64.urlsafe_b64decode(payload + "=" * (-len(payload) % 4)))
print("sub:", claims["sub"])
print("lifetime (seconds):", claims["exp"] - claims["iat"])
```

The same `claims` dictionary holds `iss` and `aud` for comparison with the Claude API federation settings.